Moving a Messages API integration that uses remote Model Context Protocol (MCP) servers to Microsoft Foundry or Claude Platform on AWS calls for a check of its beta header. Code that sends `mcp-client-2026-09-15` on the Claude API uses a value that neither platform lists for Claude's MCP connector. The required header there is either `mcp-client-2025-11-20` or `mcp-client-2026-11-21`.